Usage and spending data can be pulled from the Claude Admin API without hand-written HTTP. The older reports, `GET /v1/organizations/usage_report/messages` and `GET /v1/organizations/cost_report`, are legacy, still supported and absent from the SDKs. The beta usage and cost analytics endpoints do have SDK and CLI support:

```bash
ant beta:organization:analytics:usage list
ant beta:organization:analytics:cost list
```

In Python these are `list` methods on `client.beta.organization.analytics.usage` and `client.beta.organization.analytics.cost`, backed by `/v1/organizations/analytics/usage` and `/v1/organizations/analytics/cost`.